**I'm new to the Code Modernization plugin. Which files should I expect to see from the early stages, before any code gets rebuilt?**

The `modernize-status` command of Anthropic's Code Modernization plugin lists these artifacts for the early stages:

| Stage | Artifacts |
|---|---|
| intent | `INTENT.md` |
| preflight | `PREFLIGHT.md` |
| assess | `ASSESSMENT.md`, `ARCHITECTURE.mmd` |
| map | `topology.json`, `TOPOLOGY.html`, `*.mmd`, `extract_topology.*` |
| extract-rules | `BUSINESS_RULES.md`, `DATA_OBJECTS.md` |

`INTENT.md` records what the person wants and is written by `/code-modernization:modernize`. For preflight, the status command also looks for the Check 0 human answers and the Check 6 scope-boundary finding in `PREFLIGHT.md`, and checks where `legacy/$system` points and whether that directory exists (`$system` is the system's name).